**Who can warn, mute or temporarily ban users in MCP channels**

Warnings, mutes and temporary bans are the measures available against users who violate the Code of Conduct in the Model Context Protocol (MCP) community. Those who apply them have moderation tools on Discord and GitHub Discussions and can use private moderator channels. They are free to leave the post whenever they choose, and Core Maintainers can take it away for a Code of Conduct violation or for falling short of moderation standards. The post is Community Moderator.